# Troubleshooting web tool rows and removals in Claude Desktop on 3P

These entries cover the built-in Web Search and Web Fetch tools in Claude Desktop on third-party (3P), and the rows where users set them under **Plugins > Your plugins > Show all**.

**Web Fetch still works after removal.** Setting `disabledBuiltinTools` to `["WebSearch", "WebFetch"]` normally removes both tools entirely. If the organization routes Web Fetch through its own MCP server, `"WebFetch"` doesn't remove it, and an object entry for `WebFetch` with `surfaces` changes nothing either. The tool stays on throughout the app, and the **Web fetch** row stays.

**A tool vanished everywhere and a configuration warning appeared.** The `surfaces` field, which limits a removal to `"claude"` (the Claude tab) or `"code"` (Code sessions), works only for `WebSearch`, `WebFetch` and single-site entries. Look for an object that names a different tool, or one whose `surfaces` has neither value. Either mistake removes the named tool everywhere.

**A user can't pick Default.** The configuration sets the minimum. With the tool set to `"ask"` in `builtinToolPolicy`, the choices are **Always ask** and **Blocked**, shown next to **Restricted by your admin**.

**A tool has no row.** A tool listed in `disabledBuiltinTools` leaves the user nothing to set.

**The row is on the Plugins page but missing from the + menu.** The tool was removed from one part of the app only. The **Plugins** page keeps the row, and the message box's **+** menu omits it in that part.

**A user can't find the control for search.** The **Web search** row shows where the provider or gateway runs Web Search and `disabledBuiltinTools` doesn't list it. With the built-in web search server configured, users control search from that server's own row, which is also under **Plugins** in the **+** menu.